A Model Context Protocol (MCP) client that receives no content for a resource cannot tell whether the resource is present but blank or missing altogether. To remove that ambiguity, a server whose requested resource does not exist must send JSON-RPC error `-32602` (Invalid Params) and is prohibited from answering with an empty `contents` array. The prohibition is a MUST NOT in SEP-2164, the MCP proposal created on 2026-01-28. Its Final text is a historical record, and the current specification and changelog govern.